**Q: I'm new to CI and want my Claude prompt tested on each pull request. What does the workflow actually need to do, and does it have to be GitHub Actions?**

It doesn't. GitHub Actions works, and so does any CI (continuous integration) system that can run your eval script. The workflow runs a smoke eval, a small set of cases from your full suite that finishes while you wait, and it does four tasks in this order:

1. Run the eval script and save what it returns as JSON.
2. Score those results against the threshold, which is the lowest passing score.
3. Comment on the pull request with the results.
4. Fail the check if the score is below the threshold.

The comment shows the engineer which cases broke.